An IT administrator at a logistics firm gets a ticket: the nightly job that summarizes delivery exceptions fails with HTTP 403, yet a colleague's copy of the same request succeeds. The developer has already spent an hour rewriting the prompt.

The job calls the Claude Messages API (`POST /v1/messages`), and the response body carries `permission_not_held` in `error.details.error_code`. This code concerns who the request acts for. The user or service account behind the request doesn't have a permission that the request needs, so edits to the prompt won't change the result.

The remedy belongs to an organization admin, who can give that user or service account a role that includes the missing permission. The administrator does this for the nightly job's service account and asks the developer to run it again.